The Flutter troubleshooting guide in the Zoom plugin for Claude treats runtime permissions as one of the checks for failed Zoom Video SDK initialization. It says that the app should request them before init or join. The permissions it names are camera, microphone and Bluetooth connect, with Bluetooth connect applying on newer Android versions.